**Getting outside code without fetching it in a Claude directory plugin**

A plugin that depends on outside code has two substitutes for a fetch command: include the code in the plugin, or have the README ask people to install it. Hooks, scripts, and skill lines should neither fetch code nor alter a package manager's settings. For organizations with Verified status, the Claude plugin directory's scan refuses new plugins and updates that introduce either behavior, reporting **Installs code in a way the directory can’t check**. Commands to delete include `git clone` and `brew install` for fetching and `npm config set` for settings.